**Designing a live UI on top of Claude Managed Agents. What channel do I use to show output as it arrives and let the user step in?**

Build on the session event stream. It covers both directions: your application sends events to the session and streams the session's responses. It also lets you interrupt or redirect the session while it is still running, which is what your step-in control needs.

Tool approvals travel as events too. A call waiting on you appears as `agent.tool_use`, `agent.mcp_tool_use` or `agent.custom_tool_use`, and you answer with a `user.tool_confirmation` event. If you interrupt, a pending custom tool call can close, and your application should skip a call that closed before it ran. Claude Managed Agents is in beta, under the `managed-agents-2026-04-01` beta header.